**Q: I set `workflows.inline_agents` to disabled on a Claude Managed Agents agent and got a 400. Why?**

Check whether `workflows.predefined_agents` is empty or missing. In the Managed Agents (beta) `multiagent_20261001` block, `workflows.inline_agents` controls whether a workflow, the multi-agent program your agent writes, may define agents of its own. It defaults to `{"type": "enabled"}`. Setting `{"type": "disabled"}` stops that, and `workflows.predefined_agents` must then contain at least one agent or the request is a 400.

```
workflows: {"type": "enabled",
            "predefined_agents": [...],
            "inline_agents": {"type": "disabled"}}
```

Either list one or more agents you've created, or leave inline agents on. Agents in the `subagents.predefined_agents` roster don't satisfy this requirement. Also note that Amazon Bedrock doesn't take the `multiagent_20261001` type at all.